An engineer's Slack thread with Claude has gone in circles, and she wants a clean start without abandoning the discussion her team already wrote there.

Claude Tag, Claude working in Slack, lets her do that by sending this in the thread:

```
@Claude !restart
```

Claude archives the session (the working context bound to that thread) right away and starts a fresh one that rereads the thread.

A thread's session is replaced in two other cases, each with its own trigger. If the session gets stuck and fails, Claude starts the replacement when the next message arrives in the thread. If the session is deleted, for example by a retention policy or through the Compliance API, Claude starts a new session when someone mentions Claude in the thread. Outside these cases, the same session keeps resuming as people reply.